**Which file to open: a decision guide for the Chat SDK × Claude Managed Agents quickstart**

This guide covers `managed-agents/chat-sdk` in the anthropics/claude-quickstarts repository, a browser research analyst that pairs Vercel's Chat SDK with Claude Managed Agents. One persistent Managed Agents session does the research for each conversation.

**Do you want a different model or different instructions?** Go to `setup/agent-config.ts`. The analyst's entire behavior consists of the model and the system prompt kept in that file. Run `npm run update-agent` after editing it.

**Is the question how a turn runs, how reply text is previewed, or who owns a session?** The place is `src/managed-agents.ts`, the bridge to Managed Agents, which contains the turn loop, the token previews and the session ownership check. Replies that arrive whole rather than streaming are not necessarily a fault: token previews (`event_deltas`) are gated per organization while the 2026-07-01 Managed Agents update rolls out.

**Does it concern the data in the sidebar?** Listing sessions, creating them and replaying them all happen in `src/sessions.ts`, which supplies the sidebar's data.

**Is it about how live updates reach listeners during a turn?** Read `src/activity.ts`. It fans turn activity out to live subscribers within the same process.

**Are you still setting up, or stuck on an error?** Start with `skill.md`. Besides the setup walkthrough, it collects gotchas and debugging help, and its part titled "Two held streams, no webhooks" gives the notes for porting the analyst to another chat surface.